**Q: Can I use the `bedrock-mantle` limitations as my checklist for what Claude Managed Agents can't do on Bedrock?**

No, that list describes a different endpoint. The features marked unsupported on `bedrock-mantle`, such as server-side tools and the Files API, apply to Claude in Amazon Bedrock's Messages API endpoint and do not cover Claude Managed Agents.

Managed Agents is available on Amazon Bedrock through an endpoint of its own. It also comes with its own client, its own setup, and its own permission policy defaults. Its gaps are listed separately, in the part of the "Claude Managed Agents for Amazon Bedrock" guide that explains what differs on Bedrock. Build your checklist from that guide.